For every answer about a client to use the same numbers, the Whatagraph Marketing plugin for Claude builds a single view of that client's marketing in Whatagraph. Many ad accounts are rolled into one data source, spend is placed beside revenue or leads, and return on ad spend (ROAS), cost per acquisition (CPA) or cost per lead (CPL) is defined one time. The plugin's Claude marketplace listing gives this work to client-setup.